**New to this plugin. If a supplier leaves something out of their bid, does claude-for-manufacturing fill in a sensible default?**

It does not. The plugin's supplier-bid contract requires every value on the record to be what the supplier stated, together with where they stated it. A bid that quoted a lot price therefore has no unit price on the record, and a bid that said nothing about the quality clauses has not accepted them. This follows the plugin's `absent-is-not-zero.md` rule. A field the supplier did not supply is set to null and named in `fields_missing`, the record's list of omitted mandated fields. It is never zero, never a default, and never "probably included."